Output shapes and the other output-token levers on the Claude API save time by making the visible reply shorter, and that carries two risks. A shape, meaning a prescribed form for the reply, can cut content that the task needs. Inside an agent, shorter replies change what happens next, so the effect reaches past the reply that was trimmed. Quality should be checked on the project's eval before the change is called a win.